How does Claude Code choose which skill, meaning which folder of task instructions, to bring in for a request? It holds what you asked up against every available skill and activates the ones that fit, which can be more than one. The text it compares your request to is each skill's description, written in the frontmatter of that skill's `SKILL.md` file.